# Deciding when to let traffic back in

An operations engineer at a warehouse-robotics company has just upgraded self-hosted Claude Managed Agents. The deploy commands finished, and the teams whose tools message the agents are asking whether they can resume. She wants better evidence than a clean exit from the deployment tool.

The check is the same on Kubernetes and Docker Compose: start a session and ask the agent to run a command. If the command runs, clients can send messages again. That is also the moment to finish changes that had to wait for the upgrade, such as replacing exposed secrets.

If the new release doesn't start, or the agent's command doesn't run, she should troubleshoot the upgrade first. Rolling back is the option when the cause can't be fixed. Because the database migration can't be undone, a rollback might mean restoring a backup, which loses everything written after that backup was taken.